Priya builds a literature-review agent and wants to compare ways of keeping long runs under the token limit. She has copied her script four times, once per experiment, and every bug fix now has to be made in four places.

The Claude Cookbook notebook on context engineering (published March 20, 2026) avoids this with one Python agent loop, `run_research_session`, whose extras are all optional:

```python
def run_research_session(
    initial_prompt: str,
    *,
    context_management: dict | None = None,
    betas: list[str] | None = None,
    memory_handler=None,
    max_turns: int = 12,
    label: str = "session",
    verbose: bool = True,
) -> SessionResult:
```

Called with only a prompt, it is the baseline with no context management. The same function runs compaction (summarizing the window) and tool-result clearing (dropping old tool output) through `context_management` and `betas`, and memory (notes in external storage) through `memory_handler`. A run lasts at most 12 turns unless Priya changes `max_turns`.